**Q: Is it true that Vapi's CEO put together the first Composer prototype in one evening?**

Yes. Jordan Dearsley, Vapi's CEO and co-founder, built the first working prototype of Composer, the company's assistant for creating voice agents through natural language, in a single evening. He used the Claude Agent SDK, a collection of tools for building agents on top of Claude Code. The SDK reduced the agent-loop and context-management code the team had to write, and Dearsley said it "let us reach a level of agentic reliability earlier than we would have otherwise." The finished product took longer. Going from that prototype to general availability required 2.5 months and five engineers, led by Dev Seth, Manager, Product Engineering.